A travel-booking agent checks fares with several tools, and its developer wants Claude Sonnet 5.5 to answer without reasoning first. He sends `thinking: {type: "disabled"}` to the Claude API and receives a 400 that tells him to use a different type.

Claude Sonnet 5.5 does not accept the disabled type. Turning thinking off on this model is done with:

```
thinking: {type: "between_tools"}
```

In that mode Claude Sonnet 5.5 does not think before responding. The short updates that it writes between tool calls come back as thinking blocks, so the agent's response handling should still expect blocks of that kind even though thinking is off. The developer's other option is to leave thinking on and run Claude Sonnet 5.5 at a lower effort.